Get Plugin, the Claude API endpoint that retrieves a Plugin by ID for Claude Enterprise organizations, can be called with curl as shown here. `$PLUGIN_ID` holds an ID prefixed `plugin_`. The `anthropic-version` header carries `2026-10-21`, and the key in `$ANTHROPIC_API_KEY` is sent as a bearer token in the `Authorization` header.

```bash
curl https://api.anthropic.com/v1/organizations/plugins/$PLUGIN_ID \
    -H 'anthropic-version: 2026-10-21' \
    -H "Authorization: Bearer $ANTHROPIC_API_KEY"
```